**Reading and writing stored state from an action**

An action in the anthropics/claude-agent-sdk-demos email agent that changes persistent UI data works on the whole state object. The specified TypeScript design has it read the object by state ID and write the complete object back. A read for an ID that has no state returns `null`, so the handler has to allow for that result. The read is `uiState.get<T>(stateId: string): Promise<T | null>` and the write is `uiState.set<T>(stateId: string, data: T): Promise<void>`, both on the `uiState` member added to `ActionContext`.

```typescript
await context.uiState.set(stateId, state);
```